**Checking an exported file with `axt-verify events FILE`, two events had no proof, yet only one counted as a real failure. What's the distinction?**

It comes down to whether a checkpoint, the signed commitment to the Access Transparency transparency log (in beta), already covered the event's index.

When no published checkpoint covers the index, `events FILE` waits up to a minute for one. If none arrives, the event is reported as not yet covered, with exit status `3`, and you run again later. Seeing the same event uncovered on two runs at least a day apart is grounds to escalate it as a verification failure.

When the latest checkpoint already covered the index at the start of the check and no inclusion proof is served before the wait runs out, the exit status is `1`, a verification failure.